**Problem set with solutions: token costs for Claude Mythos 5.2**

Prices are per million tokens (MTok). Claude Mythos 5.2, which only verified organizations can use, charges $8 for input, $40 for output, $10 for a 5-minute prompt cache write, $16 for a 1-hour cache write and $0.20 for a cache read.

**Problem 1.** A job uses 3M input tokens and 0.5M output tokens with no caching. Price it on four models.

*Solution.* Mythos 5.2 costs 3 × $8 + 0.5 × $40 = $44, and Claude Fable 5.2 costs the same. Claude Opus 5.6 ($4 / $20) comes to $22, half as much. Claude Sonnet 5.6 ($2 / $10) comes to $11, a quarter. Claude Haiku 5.5 is lower still, with prices starting from $0.10 / $0.50.

**Problem 2.** The Mythos 5.2 job moves to the Batch API.

*Solution.* Batch requests take 50% off input and output alike, giving $22.

**Problem 3.** A 200,000-token prompt is cached on Mythos 5.2. Price each operation.

*Solution.* A 5-minute write is $2.00, a 1-hour write is $3.20, and each read is $0.04. The same tokens as ordinary input cost $1.60.

**Problem 4.** Compute the cache read rate on Mythos 5.2, Opus 5.6 and Sonnet 5.6.

*Solution.* The percentage of the base input price depends on the model. Mythos 5.2, Fable 5.2, Mythos 5.1 and Fable 5.1 use 2.5%. Opus 5.6, Opus 5.5, Sonnet 5.6 and Sonnet 5.5 use 5%, and models without a reduced rate use 10%. Mythos 5.2 gives 2.5% × $8 = $0.20, Opus 5.6 gives 5% × $4 = $0.20, and Sonnet 5.6 gives 5% × $2 = $0.10.